**Why an agent in a locked-down VPC can still fetch a web page**

An agent whose sandbox sits behind a strict firewall may still search the web and read pages. In Claude Managed Agents (beta), a `self_hosted` environment runs tools such as bash in your container, so their outbound traffic is limited by your VPC or firewall. Two tools are exceptions that run on Anthropic's servers in both `cloud` and `self_hosted` environments: `web_search` and `web_fetch`. Control them separately, either by disabling them or by restricting each one with `allowed_domains` / `blocked_domains`.